**Did I botch the setup? Saved a few minutes ago, status says Active, bucket's empty.**

Probably not. With Enterprise Frontier Safeguards (EFS, in beta), a workspace's change to customer-owned storage takes time. While it's pending, **Active** in **Storage destinations** with no new objects under `slab/` or `safeguards-data/slab/` is expected even when setup succeeded.

Send only test requests with no sensitive data for now, because the workspace's Sealed Safety Data might go to Anthropic-managed storage during the wait. One exception exists on Claude Platform: for an existing workspace on Legacy Zero Data Retention (ZDR) that gets its first bucket, Anthropic retains no more of its data than on Legacy ZDR until the change takes effect. If nothing has arrived 4 hours after the change, contact your Anthropic account team.